**Handover Note: Why Our Go Config Has Two Model Constants**

To whoever maintains this package next: you will find `executorModel` and `advisorModel` declared side by side, and they are meant to stay together.

We call the Claude API's advisor tool through the Anthropic Go SDK. Such a request names a model in two places. The `Model` field of `anthropic.BetaMessageNewParams` is the executor, the request's top-level model. The `Model` field of `anthropic.BetaAdvisorTool20260301Param` is the advisor.

```go
const (
    executorModel = "claude-sonnet-5-6"
    advisorModel  = "claude-opus-5-6"
)

response, err := client.Beta.Messages.New(ctx, anthropic.BetaMessageNewParams{
    Model:     executorModel,
    MaxTokens: 4096,
    Tools: []anthropic.BetaToolUnionParam{
        {OfAdvisorTool20260301: &anthropic.BetaAdvisorTool20260301Param{
            Model: advisorModel,
        }},
    },
    Messages: []anthropic.BetaMessageParam{
        anthropic.NewBetaUserMessage(anthropic.NewBetaTextBlock("Plan the database migration")),
    },
    Betas: []anthropic.AnthropicBeta{anthropic.AnthropicBetaAdvisorTool2026_03_01},
})
```

The constants are coupled by a rule: advisor >= executor. An invalid pair is rejected with HTTP 400, so if this call starts returning 400 after someone edits either value, compare the two first.

You may also wonder about some other choices.

*Why the `Beta` types?* The advisor tool is a beta feature. It therefore goes through `client.Beta.Messages.New`, its `Tools` slice holds `anthropic.BetaToolUnionParam` values, and `Betas` lists the advisor constant shown above.

*Where is the code that answers the tool call?* None exists, and none is missing. Anthropic defines this tool and it runs server-side, so there is no `tool_result` round-trip for our service to handle for it.